**The Claude Tag API says "changes through the Claude Tag API are not enabled for this organization". I assume my key has the wrong scope, so should I get a new one?**

A scope problem would show a different code, `api_key_scope_missing`. The message you quoted belongs to `claude_tag_writes_not_enabled`, a `403` that describes your organization: it is limited to reading through this API. That limit sits on the organization, so the fix isn't in the key's scopes. Ask your Anthropic account team what your organization is able to change. The Claude Tag API is in beta and is offered to Claude Enterprise organizations only.